Which terms apply to the offering that puts stored Claude prompts and responses in your own cloud account? Your agreement with Anthropic does, such as the Commercial Terms of Service, the Service Specific Terms, and the Internal use only terms. The offering available under that agreement is Enterprise Frontier Safeguards, or EFS. Keep in mind that it is still in beta.